# Internal help desk replies: three tickets about MCP tunnel pages

These answers concern MCP tunnels in Claude Enterprise and their pages under **Organization settings > Tunnels**.

**Ticket 1: "My tunnel says 'Use connect tokens for this tunnel'. Am I on alpha?"**

Possibly, but the prompt can't tell you. A `3.0.0-alpha` release of the Helm chart shows it, and so does release 3.0.0 or later after an upgrade from alpha. A **Beta token** on the page is ambiguous in the same way. Find out which release the install runs. The alpha chart follows the upgrade for alpha releases, while 3.0.0 or later follows the regular upgrade to a new release. In both cases, complete the checks for upgrading from the research preview before starting.

**Ticket 2: "There's a Beta badge and the banner 'This is a beta tunnel'. Which one counts?"**

The banner counts. Whenever a page has that banner, the connect-tokens prompt or a Beta token, the banner or token decides the path and the **Beta** badge doesn't. Your banner means Helm chart 2 or earlier, or the research preview's Docker Compose file. That tunnel has to be replaced instead of upgraded, and the research preview checks come first here too.

**Ticket 3: "I see no Connect tokens section and no banner at all."**

That page belongs to a research preview tunnel in an organization that doesn't have access to MCP tunnels. Don't pick a procedure yet. Ask the account team for access to MCP tunnels, and afterward look at the tunnel's page again to see which starting point it shows.